Version 5.1 of Claude Fable and of Claude Mythos remains served on the Claude API, under `claude-fable-5-1` and `claude-mythos-5-1`. Both are the previous versions of their lines, and a request that names "fable 5.1" or "mythos 5.1" resolves to them. New work should prefer `claude-fable-5-2` or `claude-mythos-5-2` respectively, keeping in mind that Mythos 5.2 is for verified organizations only.